# Reading the fingerprint pipeline used in an MCP tunnel CA replacement

A fingerprint is a hash that identifies one certificate. On a Claude Enterprise MCP tunnel, it is how you tell an Owner (someone with the Owner or Primary Owner role) which certificate authority (CA) to retire. This passage covers tunnels where you supplied the server certificate, which on Helm means `serverCertSecret` is set.

Two files are involved. The deployed server certificate is `tls.crt`, and the CA that signed it has its own certificate, `ca.crt`. The value to write down belongs to that signing CA's `ca.crt`. Print it with OpenSSL 3 from the directory where that file sits:

```bash
openssl x509 -in ca.crt -noout -fingerprint -sha256 | cut -d= -f2 | tr -d : | tr A-F a-f
```

Each stage has one job:

| Stage | Effect |
| --- | --- |
| `openssl x509 ... -fingerprint -sha256` | Prints the SHA-256 fingerprint of `ca.crt` |
| `cut -d= -f2` | Drops the label before the equals sign |
| `tr -d :` | Removes the colons |
| `tr A-F a-f` | Lowercases the hex digits |

Recording this string is the first step of the replacement, and it gets used in the last one. Once the tunnel passes its tool-call test, you ask an Owner to find the CA with the old fingerprint under **Certificates** on the tunnel's page (**Organization settings > Tunnels** in claude.ai) and revoke it. If that CA was already revoked before you began, skip this step.

Accuracy matters because revocation takes effect at once. Any install still relying on the revoked CA starts failing requests immediately, and the failures last until an Owner adds that CA back or you replace it.